After a routine package update, Tomasz's support chatbot crashes with `MissingMethodException`. His own project compiles cleanly. The failure comes from a shared logging library, built by another team months ago, that records why each beta message from Claude ended.

The cause is a change in Anthropic C# SDK 13.25.0 (2026-12-22). In that release the `StopDetails` property on beta messages began returning `BetaStopDetails`, a union, meaning a value that can be one of several types. Any library that was built against an earlier SDK version and reads `StopDetails` on a beta message throws `MissingMethodException` until it is rebuilt.

Tomasz asks the other team to rebuild the library against 13.25.0. They also need to review how it reads the property, because code must now check the union's type before reading a refusal's fields.